**Two messages for one broken bookmark**

A developer's archiving tool for a consulting firm saves its place in a config file between runs. After a bad edit, resuming fails on two parts of Claude Platform's Compliance API, each with HTTP 400 `invalid_request_error` but with different wording.

Both errors mean that a pagination cursor, the `after_id` or `before_id` value, could not be decoded. The Activity Feed echoes the value when it is neither a cursor the API issued nor a well-formed activity ID:

```text
Invalid activity_id format: 'activity_invalid123'
```

The chat and chat message endpoints name the parameter instead:

```text
Invalid pagination cursor for 'after_id'
```

In either case the tool should send the `first_id` or `last_id` value returned by the previous page, copied exactly. Its error handling should match on the status code and `error.type`, since message text might be reworded.